`enabled` is a Boolean on the `grep`, `read` and `web_fetch` entries of `tools.agent_toolset_20260401.configs` in the Anthropic Terraform provider's `anthropic_beta_bedrock_agent` resource. Its value decides whether that one tool is enabled and available to Claude. The toolset also has `default_config`, a default configuration applied to all tools in the set, and a per-tool `enabled` value overrides that default.

```terraform
tools = [{
  agent_toolset_20260401 = {
    configs = [{ web_fetch = { enabled = false } }]
  }
}]
```